# A conversation about a desktop automation budget

*Two engineers are planning a Claude computer use agent that fills in spreadsheets and edits configuration files.*

**Ines:** My notes say that computer use adds around 1,200 input tokens per request. Is that still right?

**Tobias:** Only for the earlier tool versions, `computer_20251124` and `computer_20250124`. Those add 466–499 tokens to the system prompt, and each tool definition takes about 735 input tokens, a number measured with `computer_20250124`. With one definition that lands near your 1,200. None of it applies to `computer_toolset_20260801`.

**Ines:** We're declaring the toolset, on Claude Sonnet 5.

**Tobias:** Then budget about 4,590 tokens with the default members. If the agent doesn't need the `zoom` member, disable it with `configs` and you drop about 410, leaving roughly 4,180.

**Ines:** How do I confirm that instead of trusting subtraction?

**Tobias:** Ask the token counting endpoint for an estimate before you send anything. After a real request, `usage` in the response has the exact count.

**Ines:** File edits will go through the text editor tool. Is that included?

**Tobias:** No. Bash and text editor tools used next to computer use have their own token costs. `text_editor_20250728` needs 974 additional input tokens on Claude 4.7 and later models and Claude Mythos Preview, and 745 on Claude 4.6 and earlier, all beyond the base tokens. Claude Sonnet 5 falls in the first group.

**Ines:** That covers the declarations. What accumulates while the agent works?

**Tobias:** Computer use follows standard tool use pricing, so what comes back to Claude is billed. Screenshots and zoom images in tool results are charged as image input, and tool execution results consume tokens too. Give those their own line in the budget.